**Prompting Claude to use the whole session on a big job**

An analytics team asks Claude to convert a large set of reporting scripts into a new pipeline. They want each session to get as far as possible, and they don't want one to end with half-finished changes that were never committed.

Anthropic's guidance for current Claude models is to encourage complete use of the context window, the space Claude has for the conversation and its output. Prompt Claude to complete components efficiently before moving on. The sample prompt reads:

```text
This is a very long task, so it may be beneficial to plan out your work clearly. It's
encouraged to spend your entire output context working on the task - just make sure you
don't run out of context with significant uncommitted work. Continue working
systematically until you have completed this task.
```

It asks for planning, full effort, protection against losing uncommitted work, and persistence to the end.